**Orchestrator: splitting oversized work across lower-cost Claude models**

An orchestrator is a multimodel design on Claude Platform for work that goes past one context window, the amount of text a model can hold in a single request. The job is divided into parts, and lower-cost models receive those parts. Anthropic measured a second model in two shapes, this one and the advisor. Both apply more narrowly than prompt caching, which was usually the largest cost lever in Anthropic's internal measurements.